A finance manager knows her team argued over fourth-quarter spending in one of several calls during the first week of March 2026. She needs that particular conversation and does not have its ID.

The Zoom MCP server's `search_meetings` tool finds meetings from what was discussed. The example in the Zoom plugin's zoom-mcp skill passes four inputs: a search query `q`, a date range given by `from` and `to` in YYYY-MM-DD form, and a `page_size`.

```text
search_meetings
  q: "Q4 budget discussion"
  from: "2026-03-01"
  to: "2026-03-06"
  page_size: 20
```

The call needs the scope `meeting:read:search`. Searching is the first of two steps. She then chooses the right meeting from the results and passes its ID or UUID to `get_meeting_assets` to retrieve the material linked to it.